A `compaction` entry in `usage.iterations` of the Claude beta Messages API reports the token usage of the compaction operation itself. That operation is the server-side request that summarizes the context being closed. The entry does not give the size of the context that was compacted away, and its token counts can be much smaller than that context. For example, a compaction that closes a ~200k-token context can report only a few thousand tokens. The entry's schema type is `BetaCompactionIterationUsage`.